A product lead wants to report that a Claude-powered email-triage tool got better, and asks how anyone can be sure the prompt was not shaped around the very emails used for the final score.

Eval hill-climbing for Claude apps answers with a structural separation. Cases are split into train, whose transcripts may be read, and a held-out test set, which is only scored. The outer session that runs the loop does not read transcripts itself, and it sees scores only when choosing changes. Reading is left to an analyzer subagent that is given train data alone. This separation is the data-isolation guarantee: nothing from the held-out test set can leak into a proposed change, because the thing proposing changes never sees anything but train. The lead reports the test-set delta versus the starting point.